One call to delete and one call to rewrite: that is the cleanup for two hosted-only features when a client moves to a self-hosted Claude Managed Agents server. The rewrite applies to session outcomes. The server answers an outcome definition with `400`, so the task description goes into a `user.message` event. The deletion applies to Dreams, which the server doesn't have. Those requests get `404` and should come out of the client code.